To let members ask again for a blocked directory connector through the Claude API, the caller needs an Admin API key, and that key must carry the `write:connector_requests` scope. This is the accepted credential for Delete Connector Request Block, called with `DELETE /v1/organizations/connector_request_blocks/{directory_connector_id}`. The call is in the Connectors API, which is in beta. Claude Enterprise organizations can use that API, while Claude Platform (Claude Console) organizations and organizations with HIPAA readiness enabled cannot.